**Q: I picked Manual in my conversation. Does that carry over to my scheduled task that writes to Google Drive?**

Set it on the task itself. Every scheduled task in Claude has an approval mode of its own, so if you want to approve each change made through the Google Drive connector, select **Manual** for each scheduled task that uses Google Drive. With two tasks that create Drive files, for instance, you'd set **Manual** on both. Watch the prompt when Claude asks, too: **Allow once** approves only that change, whereas **Allow for all scheduled runs** lets later runs use that tool without asking. On Team and Enterprise plans, an Owner or Primary Owner can limit these approval choices.